The prompt output of the code map template, in the playground skill of Anthropic's Playground plugin, joins system context with the user's comments. It begins by naming the project's architecture and the visible layers, then gives feedback per component under the component's name and file path. Only comments the user added are included, and the visible layers are mentioned when the full system is not on display.

```
This is the [PROJECT NAME] architecture, focusing on the [visible layers].

Feedback on specific components:

**API Client** (src/api/client.ts):
I want to add retry logic with exponential backoff here.
```